**Why MCP parameter headers need encoding**

Model Context Protocol (MCP) SEP-2243, "HTTP Header Standardization for Streamable HTTP Transport", lets a server mark a tool parameter with `x-mcp-header` so that clients copy its value into a header named `Mcp-Param-{Name}`. The proposal was created on 2026-02-04 and has Final status. It records the design as accepted, and the current MCP specification governs any later changes.

Clients MUST encode each parameter value before it goes into a header, both to transmit it safely and to prevent injection attacks. The limits come from RFC 9110, under which a header field value consists of visible ASCII characters (0x21-0x7E), space (0x20) and horizontal tab (0x09). Four things are explicitly prohibited: carriage return (0x0D), line feed (0x0A), the null character (0x00) and any character above 0x7F.

Whitespace raises a separate problem. Spaces and tabs are legal in a header value, but HTTP parsers typically trim them from both ends. A value that begins or ends with a space or tab therefore has to be Base64-encoded to arrive intact, so `" padded "` travels as:

```http
Mcp-Param-Text: =?base64?IHBhZGRlZCA=?=
```

That line follows the general form for any value that cannot be sent safely as plain ASCII. The client takes the UTF-8 representation of the value, Base64-encodes it and wraps the result:

```text
Mcp-Param-{Name}: =?base64?{Base64EncodedValue}?=
```

The prefix `=?base64?` and the suffix `?=` signal the encoding. They are case-sensitive and must be written exactly as shown, in lowercase. Servers and intermediaries that need to inspect such a value MUST decode it.